# Compliance Settings in the Claude API

An organization that uses the Claude API has a resource called Compliance Settings, which records whether the Compliance API is enabled for that organization. The Get Compliance Settings endpoint reads it:

```
GET /v1/organizations/compliance_settings
```

## A singleton resource

The path contains no ID because Compliance Settings is a singleton, meaning that each organization has exactly one. With only one to choose from, the request has nothing to select, and the path ends at `compliance_settings`.

## What the endpoint returns

The response body is an `OrganizationComplianceSettings` object with two fields:

| Field | Content |
|---|---|
| `type` | The string `"compliance_settings"` |
| `state` | A `ComplianceSettingsState`, which tells whether the Compliance API is enabled for this organization |

The `type` field identifies the kind of object. The answer that a caller is looking for lives in `state`.

## Organizations with a parent

For an organization that has a parent organization, `state` can reflect more than the organization's own configuration. Such an organization reads the state inherited from the parent's configuration, or `enabled` if the Compliance API is on for that organization by itself. An enabled result for a child organization therefore has two possible origins: the parent's configuration or the organization's own activation. The returned object holds only `type` and `state`, so it reports the resulting state without naming which origin produced it.